`/plugin-dev:create-plugin`, the guided plugin-building command in the plugin-dev plugin for Claude Code, scaffolds the plugin's directories with bash during Phase 4:

```bash
mkdir -p plugin-name/.claude-plugin
mkdir -p plugin-name/skills/<skill-name>   # one dir per skill, each with a SKILL.md
mkdir -p plugin-name/agents                # if needed
mkdir -p plugin-name/hooks                 # if needed
# Note: plugin-name/commands/ is a legacy alternative to skills/ — prefer skills/
```

Every skill gets a directory of its own holding a SKILL.md file. The `agents` and `hooks` directories are created only if the plugin needs them. The command describes `plugin-name/commands/` as a legacy alternative and prefers `skills/`.